Claude's sessions for a Claude Tag Slack channel can run in an active environment belonging to the organization, or in one of the organization's self-hosted runner pools, provided that every member may use the pool. An environment's identifier begins with `env_` and a pool's begins with `ccpool_`. With the Anthropic Terraform provider, either one goes in the string `environment_id`, under `settings` on the `anthropic_beta_claude_tag_slack_channel` resource, and a null value there removes the stored choice.